**Troubleshooting: a Team or Enterprise member cannot yet use the 10x Genomics extension in Claude**

*Situation.* A researcher in a Claude Team or Enterprise organization wants to run Cell Ranger pipelines through conversation but does not have access to the 10x Genomics desktop extension.

*Check 1: the Allowlist.* The Desktop Extension Allowlist restricts which desktop extensions an organization's users can access. An Organization Owner can see its state at Admin settings > Connectors, on the "Desktop" tab, where the toggle is labeled "Allowlist". When the organization uses it, the Owner confirms that the toggle is on, clicks "Browse", enters "10x Genomics" in the search field, selects 10x Genomics, and clicks "Add to your team".

*Check 2: the installation.* Adding the extension to the team makes it available, and team members still download the Claude Desktop App and install the extension on their own. The researcher opens Settings > Extensions in the app, clicks "Browse extensions", chooses "10x Genomics", and clicks "Install".

*Check 3: the account.* Installation ends with instructions to authenticate with a 10x Cloud Analysis account. A researcher who has no such account can create one for free, and any user who holds one can access the integration.

The first check belongs to the Organization Owner. The second and third belong to the researcher.